**My parser crashed reading `evaluation.type` because the object wasn't there. When is that legitimate?**

Two situations produce a Claude Managed Agents tool-use event with no `evaluation`, the object that names the policy behind a permission outcome. The first is an agent naming a tool that isn't enabled in the session. The server refuses it without evaluating any policy, so the event has `evaluated_permission: "deny"` and no `evaluation` beside it. The second is age: events recorded before the field existed never had one. Treat the object as optional in your parser. If you enabled only `bash` and `read`, for instance, a call naming `edit` would fall into the first case.